Step 3 of Anthropic's clinical-trial-protocol skill, in the anthropics/healthcare repository, ends with Claude displaying a concise summary. It gives the intervention name, the protocol version and date, the completion status of Step 3, the protocol sections completed, the size of the updated file and a DRAFT disclaimer. It also states the next steps: reviewing the intervention details and continuing to the fourth step for assessments and statistics. The example output begins:

```
✅ Step 3: Intervention Details - COMPLETED

Intervention: [Name]
Protocol: Version 1.0 Draft (2025-12-03)
```